claude-tag-oncall, the oncall plugin for @Claude Tag in Slack, covers the case where an alert fires with nobody around and Claude's agent connectors (admin-configured connections under Claude's own identity) don't reach the needed data. Claude is told to try once to raise the current oncall and the person most recently active in the channel: anytime during the workday, but outside roughly 8am–6pm local only someone active within the last hour. If nobody answers, it keeps investigating read-only from the alert's payload and whatever its connectors reach. Other @-mentions are limited to the urgent-group and needs-a-decision exceptions.